The keep-all default for thinking blocks on the Claude API means that reasoning from all earlier turns stays in the context when it is sent back. These models have it:

- Claude Fable 5.2, 5.1 and 5
- Claude Mythos 5.2, 5.1, 5 and Claude Mythos Preview
- Claude Opus 5.6, 5.5, 5, 4.8, 4.7, 4.6 and 4.5
- Claude Sonnet 5.6, 5.5, 5 and 4.6
- Claude Haiku 5.5

Thinking block clearing can change the default.